**Q: How many round trips should I budget for when Claude does a web search while streaming? My agent loop sends a second request after every tool call.**

In Anthropic's example stream for web search on Claude Opus 5.6, there was one. The search call, the results and the written answer all came inside a single Messages API response, with one `message_start` event at the top and one `message_stop` at the end. The `message_delta` event near the end reported `"stop_reason":"end_turn"`.

Compare the example stream for a custom `get_weather` tool on Claude Opus 5. That response ended once the tool call was written out, and its `message_delta` reported `"stop_reason":"tool_use"`. Have your loop read `stop_reason` before deciding what to do next, because a response that used web search can already contain the finished answer.